**Comparing a regulatory change to policy, and seeing what is still open**

When a specific regulatory change needs to be compared with the indexed policy library, Claude for Legal handles it through `/regulatory-legal:policy-diff`, the command for the Policy Diff agent. Seeing which gaps have been flagged but not yet closed takes a different command, `/regulatory-legal:gaps`, which runs Gap Tracker. Anthropic publishes both agents in the `regulatory-legal` plugin of its anthropics/claude-for-legal repository on GitHub.